A sales director weighing a group Claude subscription in early May 2024 had three questions. Could his reps check where an AI-written claim came from? Could Claude connect to the customer database? Could several people work on a generated proposal together?

In its May 1, 2024 announcement of the Claude Team plan, Anthropic said it would release additional collaboration features "in the coming weeks." It named three: citations from reliable sources to verify AI-generated claims, integrations with data repositories like codebases or CRMs (customer relationship management systems), and iterating with colleagues on AI-generated documents or projects. Each matched one of his questions. As of the announcement date these were planned, not yet released, so he could count them as Anthropic's stated intentions rather than launch features.